Code that matches event names in Claude Managed Agents (beta) has to account for where the event came from. An idle session is reported as `session.status_idle` on the session event stream but as `session.status_idled` by webhook, one example of webhook names that differ from stream names. For persisted events such as `user.message` and `agent.tool_use`, a domain and an action are joined by a dot, written `{domain}.{action}`. Only the stream-only event deltas depart from that convention.